**Where is the Claude SDK tool runner limited to the Messages API?**

*Our team uses Microsoft Foundry now and has Managed Agents on the roadmap, so I'd like to know where the gaps are.*

Microsoft Foundry is one of five platforms where the tool runner, the SDK helper that runs your tools when Claude calls them, is offered for the Messages API alone:

- Amazon Bedrock
- Amazon Bedrock (bedrock-runtime)
- Claude Models on Google Cloud (Anthropic managed)
- Claude Models on Google Cloud (Google managed)
- Microsoft Foundry

On each of these, the Messages API support is in beta and covers all models. None of the five has a Managed Agents entry for the tool runner. For that roadmap item, the platforms to look at are the Claude API and Claude Platform on AWS, where it is also in beta.